A newcomer who wants to collaborate with AI in ways that are effective, efficient, ethical, and safe needs an introduction to the 4D framework of Delegation, Description, Discernment, and Diligence. Within the Claude Academy collection "Collaborating with AI", the "Start here" resource that provides this introduction is called "AI Fluency: Framework and foundations".